A developer who wants to learn how to use Claude Code with Notion through MCP can find that topic in an on-demand claude.com webinar. The same session covers three further subjects: the daily Claude Code workflows of Notion engineers, Notion's time as a Claude Code design partner whose feedback shaped the product, and Notion's generative AI (GenAI) infrastructure priorities along with its approach to AI development. All four topics belong to "Building with Claude Code: Inside Notion's AI development workflow."